# How to Review a Grades 3–5 Science Plan

The science reference of the `k12-lesson-plan-creation` skill, part of Anthropic's k12-teacher-skills repository, sets three non-negotiables for grades 3–5 and specifies how the lesson ends. A draft plan can be reviewed against them in four steps.

**Step 1: Find the CER task.** Claim-Evidence-Reasoning (CER) writing belongs in every lesson that involves investigation. Confirm that the completion bar is clear: a response lacking evidence from the investigation, or lacking reasoning that connects the evidence to a science idea, is not complete.

**Step 2: Inspect the model task.** Student models must be mechanistic, meaning that they show how and why instead of only labeling what. During the Model Update phase, students revise the model to reflect the day's new understanding. Apply the skill's test here: "A labeled diagram that could have been drawn before the lesson is not a model revision."

**Step 3: Look for the crosscutting concept.** Students must name the crosscutting concept (CCC) explicitly, and leaving it implied falls short. The teacher should post the relevant CCC and require its use in both discussion and writing.

**Step 4: Check the Exit Ticket.** It should present a new small phenomenon, not the one students investigated. They apply the day's CCC or disciplinary core idea (DCI) to the prompt "Use what you figured out today to explain why ___." Responses are then sorted into *Got it*, *Almost there* and *Needs re-teaching*.